`compact-2026-09-04` is the Claude API beta for on-demand compaction. On-demand compaction is among the server-side compaction and context-management shapes honoured by the preserved-thinking check, which matches each `thinking` block against the conversation before it on models such as Claude Fable 5.2 and Claude Mythos 5.2. Without this beta, keep-tail compaction and background compaction have no natural append-only form, meaning no form that leaves already-sent content unchanged.